`mem.id`, read from the object that `memories.create` returns, is what a later `memories.update` call needs in order to move the new file. The Python example below writes a memory (one text file) into a Claude Managed Agents memory store, a public-beta feature, and then renames it. Either step returns `409 memory_path_conflict_error` if its path is already occupied.

```python
mem = client.beta.memory_stores.memories.create(
    store.id,
    path="/preferences/formatting.md",
    content="Always use tabs, not spaces.",
)

client.beta.memory_stores.memories.update(
    mem.id,
    memory_store_id=store.id,
    path="/archive/2026_q1_formatting.md",
)
```